Split domains is a beta feature for Claude parent organizations enrolled in centralized management, on Enterprise plans and Claude Platform. It lets one verified email domain sign in through more than one identity provider, meaning more than one SSO application such as an Okta app integration or a Microsoft Entra ID enterprise application. Admins also choose who sees each identity provider on the sign-in page. The feature changes sign-in only. Splitting a domain doesn't separate data, and it doesn't decide which child organization a person lands in.